`ccr_agent_updated` is the Claude Compliance API activity type, returned by GET `/v1/compliance/activities`, for a change to a Claude Code agent's configuration. It has a second use: it is emitted when an auto-provisioned agent is promoted to a configured one, and in that case `updated_fields` holds `["is_virtual"]` and nothing else. Either of two actions causes the promotion, an update request that targets the agent or the binding of an agent proxy profile (a named, reusable bundle of access policy) to it.